A junior developer at a game studio has two identifiers pasted into a chat message, one beginning `capp_` and the other beginning `apr_`. She was asked to remove a Claude Tag entry that allows some requests, and she cannot tell which value goes where in the URL.

The prefixes settle it. The Delete Bundle Domain method in the beta Claude API takes two path parameters, both strings. `bundle_id` is the Bundle's identifier and starts with `capp_`. `domain_id` identifies the Bundle Domain, the entry that allows or blocks requests, and starts with `apr_`. They fill this path:

```
DELETE /v1/organizations/claude_tag/bundles/{bundle_id}/domains/{domain_id}
```

So the `capp_` value follows `bundles/`, and the `apr_` value follows `domains/`. Her script can check both prefixes before sending the call to catch swapped arguments.